Altered contract terms or financial figures are one possible result of instructions hidden in a Word document. Leaked information is another, whether sensitive data goes out inside a web search or file system access exposes proprietary material. A third is a destructive action taken with no verification, which can happen when the add-in is left to act unsupervised. Testing has identified all three as prompt injection scenarios for Claude for Word, which should be used only with trusted documents.